Anthropic's legal adoption roadmap advises choosing pilot work that is "document-heavy and standard-shape." For an in-house team, that might be NDA (non-disclosure agreement) triage or PIA (privacy impact assessment) drafting. For a law firm, it could be diligence document review or first-draft research memos. The roadmap pairs this advice with a warning: avoid piloting Claude on novel or high-stakes matters without strong human review.